**Q: For design systems in Claude Desktop on 3P, isn't leaving `artifactsDesignSystemsEnabled` unset the same as turning it off?**

They differ. A design system is a captured set of colors, fonts, and components that Claude applies to new decks and designs. When `artifactsDesignSystemsEnabled` is off, users cannot add or pick one, and neither your organization's default nor a user's own design system applies. Nothing is deleted, though, and a conversation keeps the design system that it already uses.

While the key is unset, any plugin listed in `artifactsDesignSystemPlugins` (the key naming plugins that Claude may use as design systems) stays available. If your goal is to stop those plugins from being picked, set the key to `false` explicitly instead of omitting it.